**Questions and answers about the Day AI listing in the Claude marketplace**

*What kind of product is Day AI?*
Its listing on claude.com calls it an "AI-Native CRM," where CRM stands for customer relationship management. The listing says Day AI turns emails, chats and meetings into richly-structured CRM data and keeps that data in an LLM-optimized format (one suited to large language models) so that deep, relevant context can be retrieved.

*What tagline does the listing use?*
It reads "Know everything about your prospects & customers with CRMx".

*Does the Day AI Connector for Claude have tools for the structure of the CRM?*
Yes. For the schema, meaning the way the data is organized, there is `read_crm_schema`. Properties are covered by `create_custom_property` and `update_property_definition`.

*Which tools deal with pages, views and charts?*
Four do: `create_chart`, `create_view`, `create_page` and `update_page`.

*Are there tools that mention actions or an assistant?*
Three names refer to them. Actions appear in `create_action` and `get_assistant_actions`, and the assistant appears in `get_assistant_actions` and `update_assistant`.

*Where do `open_sidebar`, `get_share_url` and `dismiss_objects` fit?*
These three are also among the Connector's tools. As with the others, the Day AI listing supplies their names and no further description.